The `customer-inquiry-intake` skill in the Claude for Manufacturing plugin runs on a pasted email and an uploaded PDF with no connector at all. It can read Microsoft 365 mail, attachments and document libraries when they are available. Without Microsoft 365, the skill accepts the RFQ, the customer's request for a price and delivery date, either pasted or uploaded, and its extraction step is unchanged.